**Looking for a "removed by user" flag**

The developer of a furniture maker's internal records mirror wants to gray out any Claude conversation that an employee throws away in the Outlook add-in. She deletes a test conversation, fetches the record again, and finds nothing to key on.

No such field exists. Conversations in Claude for Microsoft 365 are local sessions in the Compliance API (Claude Enterprise only), and local session objects carry neither `deleted_at` nor `status`. They have no server-side lifecycle, and retention alone decides whether they are visible. Deleting a conversation in Claude for Microsoft 365, or in the Claude add-ins for Google Docs, Google Sheets, and Google Slides, happens only on the client.

Her test conversation stays in `GET /v1/compliance/apps/sessions/local` until retention removes it. The mirror can show `updated_at` as last activity, but it cannot show a deletion in the add-in.